**Q: I uploaded two plugins to Claude. One installed silently and the other showed a caution banner. Is the second one malicious?**

Not necessarily. With skill and plugin scanning on an Enterprise plan, a pass result means nothing concerning was found, and the item installs normally with no extra message. That fits your first plugin.

The caution banner signals a warn result: Claude couldn't fully verify the plugin, and it may carry risk depending on where it came from. You can still use it after acknowledging the banner. Review it carefully first, and use it only if you trust its source. Detected malicious content produces a different result, fail, which blocks the item.